`TransportSecuritySettings`, imported from `mcp.server.transport_security` in the MCP Python SDK, holds the `allowed_hosts` list of a hosted MCP server. Pass it to `mcp.run()` as `transport_security`, together with `host="0.0.0.0"`, so the server accepts requests over the network at its public hostname:

```python
from mcp.server.transport_security import TransportSecuritySettings

security = TransportSecuritySettings(
    allowed_hosts=["rooms.example.com", "rooms.example.com:*"],
)

if __name__ == "__main__":
    mcp.run(
        transport="streamable-http",
        host="0.0.0.0",
        transport_security=security,
    )
```

Here `rooms.example.com` is the example server's hostname.